Claude Code GitLab CI/CD, the beta integration that runs Claude Code in GitLab pipeline jobs, is not limited to the Claude API as its provider. For enterprise environments, it can run entirely on the organization's own cloud infrastructure. Two cloud providers are supported for this: Amazon Bedrock and Google Cloud's Agent Platform. The developer experience stays the same on either one.